**Which web tool adds a per-request charge to a session?**

For a research agent running in Claude Managed Agents (beta), searching and fetching affect the cost total differently. Every web search adds a per-request amount to list cost, the session's spend at public list rates. Fetching a page has no such charge, and the platform doesn't meter those requests. The `session.usage` event reflects this inside `server_tool_use`: searches accumulate in `web_search_requests`, whereas `web_fetch_requests` stays at `0` even when the agent has fetched pages, so it can't be used to count fetches.